# Troubleshooting: an outbound request from Claude Tag is blocked

**Symptom.** Claude, working in a Slack channel through Claude Tag (the second generation of the Claude app in Slack), tries to reach an outside service and the request is blocked.

**How requests are evaluated.** Agent Proxy is the network layer that injects credentials into Claude's outbound requests, outside the sandbox. It compares every outbound request with rules, which are match conditions. Every credential comes with a rule, and that rule determines the requests the credential may be attached to.

**Cause to check first.** Claude Tag blocks a request when nothing permits it. Look at the three things that could allow it:

1. A rule that the request matches.
2. A domain entry.
3. The network access setting of the environment, the sandboxed compute configuration that the session runs in.

If none of the three allows the request, the block is the expected behavior.

**If the request comes from a routine.** A routine is a scheduled or run-once task that Claude performs on its own. Anyone in the channel can ask Claude to set one up, list the scheduled ones, or disable one, but the routine uses the channel's access. A creator's own ability to reach the service does not carry over, so examine what the channel has been given.

**If the session runs in a self-hosted environment.** Confirm which proxy is involved. Anthropic operates Agent Proxy for Anthropic-hosted environments. A self-hosted Agent Proxy is a different component: you run it in your own network, and it carries the outbound traffic of sessions in a self-hosted environment.